A teaching assistant asks Claude to add a new TypeScript file during a hands-on session. She wants to know what shape the file will take and whether anything will enter her Git history without her say.

The CLAUDE.md of the Eval-Driven Agent Development workshop, in the GitHub repository anthropics/cwc-workshops, sets three rules for Claude here. Exports are always named, and `export default` is not used. Every `.ts` file must begin with this license header:

```
// Copyright 2026 Anthropic PBC
// SPDX-License-Identifier: Apache-2.0
```

The third rule concerns Git and is written in capitals: "DO NOT COMMIT ANYTHING UNLESS EXPLICITLY ASKED BY THE USER." Under these instructions, her new file should open with the two comment lines and export its contents by name. If she wants it committed, she has to ask for that explicitly.